**"User-created skills" setting**

"User-created skills" is a setting on the "Policy" tab of Organization settings > Plugins & skills for Claude Team and Enterprise organizations. By default, users can create their own skills in Claude and upload skill files to their personal skills list. Turning the setting off blocks both actions. Skills the organization has provisioned and Anthropic's built-in skills remain available, and users can still enable and use them.